**A fixed cutoff of ten results**

A patent-search assistant built on the Claude API pulls in long filings as it works. The developer's workaround is a helper that keeps the last ten results and discards everything older, however much or little room that frees.

Context Editing is the Claude API feature for clearing material from the context, which is the content Claude works from in a request. It is configured with thresholds that govern what gets cleared, so the rule lives in configuration instead of in a hand-written helper. It also includes a minimum-to-clear setting, which the developer chooses along with the thresholds.

One warning applies before switching. Using Context Editing has an effect on the prompt cache, so if the patent assistant relies on prompt caching, the developer should settle the thresholds and the minimum-to-clear value with that effect in view.